**`TextBlock.Type` stays a `JsonElement` in C# SDK v13**

`TextBlock.Type` belongs to a variant class, meaning one of the concrete forms that a union such as `ContentBlock` can hold. In v13 of the Anthropic C# SDK, the `Type` of a variant class is still a `JsonElement`. The move to `ApiEnum<string, T>` affects union classes, including the few that are told apart by `Name` or `Command` rather than `Type`. `BetaMemoryTool20250818Command.Command` is one of those.